Commuters use a study-notes app on the train, and tunnels cut the connection while an agent is still summarizing lectures. After reconnecting, some users find gaps in the notes. A first fix that replayed everything produced duplicates instead.

Claude Managed Agents (beta) supports a clean reconnect by pairing a new session event stream with the session's event history. The order matters, because a stream delivers only events emitted after it opens:

1. Open a new stream to the existing session.
2. List the full event history and use it to seed a set of seen event IDs.
3. Tail the live stream, skipping every event that the history list already returned.

Opening first closes the gap, and the ID set removes the duplicates. Sessions with async tools need one more step: answer the calls in the history that still wait for your answer.